**Blocking the tools that Claude Desktop adds to Code sessions**

Marta administers developer laptops at a logistics firm. She wants Claude to edit code in the desktop app without driving the built-in browser or running the app's terminal. She put those tools on her organization's MCP server block list, yet Claude kept using them.

The block list was the wrong control. In Claude Desktop, Claude Code runs as the Code tab, and the app adds its own tools to those sessions through MCP servers. Neither `allowedMcpServers` nor `deniedMcpServers` can block these Desktop-provided servers. Marta needs permission deny rules for them, placed in the managed settings that reach the session:

```json
{
  "permissions": {
    "deny": ["mcp__Claude_Browser", "mcp__terminal"]
  }
}
```

Each entry names a server as Claude Desktop names it. If a machine has no managed settings yet, she also sets `parentSettingsBehavior` to `"merge"`.